`timing.json` is the file in which Anthropic's skill-creator skill (claude-plugins-official repository) has Claude record the token use and duration of a test run. When a subagent task completes, Claude receives a notification containing `total_tokens` and `duration_ms` and is told to save the data immediately in the run directory:

```json
{
  "total_tokens": 84852,
  "duration_ms": 23332,
  "total_duration_seconds": 23.3
}
```

The skill warns that this is the only opportunity to capture the data, since it isn't persisted elsewhere. Notifications are to be processed as they arrive, not batched.